**Common executor errors in the browser use tool**

Executor errors are `is_error: true` results produced by the application code that runs calls from the Claude API's `browser_toolset_20260801`. Apart from timeouts, four cases are common:

- A refused navigation scheme: `Error: Navigation refused. Only http and https URLs are allowed.`
- An element reference that is stale or unknown.
- A member that is disabled or unimplemented: `Error: javascript_exec is not enabled in this environment.`
- A call skipped because an earlier one in the same turn failed.

Each result echoes `"toolset_name": "browser"` and omits `browser_state`.